**`disableConfigDeprecationWarnings` and the deprecated-field warning**

`disableConfigDeprecationWarnings` was introduced in Claude Desktop v1.40609.0 (2026-08-27) with an in-app warning for organization configurations that used a deprecated field. Each user was to see a dismissible notice from September 10, 2026, and once more in the 24 hours before the field stopped being accepted. The key hid only the first showing; the final 24-hour reminder still appeared. A Details dialog named each field, its replacement, the cut-off date and what changed then, and a Copy report button copied a plain-text summary for administrators. Besides third-party (3P) deployments, standard deployments whose device-management profile used such a field got the warning too.